Lower skill spend figures are one possible outcome that Anthropic flagged on Nov 20, 2026, when it announced a change to session counting. The reason it gave is that some spend for skills not made by Anthropic can be omitted from what is reported. The warning covers some skill spend figures, and it applies to the Claude Enterprise Analytics API.